Copying every MCP server domain into a host allowlist is avoidable in Claude Managed Agents. When an environment uses `limited` networking (outbound traffic denied unless opted in), a single switch can permit whichever MCP server endpoints the agent is configured with, leaving `allowed_hosts` for other destinations. In the example, only an unrelated API host is listed:

```json
{
  "networking": {
    "type": "limited",
    "allow_mcp_servers": true,
    "allowed_hosts": ["api.example.com"]
  }
}
```

The switch is `allow_mcp_servers`, and it must be enabled explicitly because the default is `false`.